# Onboarding memo: your first streamed Claude reply in Python

Welcome to the team. Your first task is a command-line script that shows Claude's answer while it is being written. Use the Anthropic Python SDK for it. Anthropic recommends the client SDKs for streaming mode on the Messages API, and a direct API integration would leave you handling every server-sent event in your own code.

```python
import anthropic

client = anthropic.Anthropic()

with client.messages.stream(
    model="claude-opus-5-6",
    messages=[{"role": "user", "content": "Hello"}],
    max_tokens=256,
) as stream:
    for text in stream.text_stream:
        print(text, end="", flush=True)
```

The `with` statement opens the stream, and `stream.text_stream` hands you text as it arrives. With `end=""` the pieces join without line breaks, and `flush=True` puts each piece on screen immediately.

It helps to know what travels underneath. A text block starts empty, grows through `text_delta` fragments, and then closes:

```sse
event: content_block_start
data: {"type": "content_block_start", "index": 0, "content_block": {"type": "text", "text": ""}}

event: content_block_delta
data: {"type": "content_block_delta", "index": 0, "delta": {"type": "text_delta", "text": "Hello"}}

event: content_block_delta
data: {"type": "content_block_delta", "index": 0, "delta": {"type": "text_delta", "text": "!"}}

event: content_block_stop
data: {"type": "content_block_stop", "index": 0}
```

For this stream, the terminal shows `Hello!`.

Plan for failures too. The API occasionally sends an `error` event in the stream, for example an `overloaded_error` with the message "Overloaded" when usage is high. A non-streaming request would normally see that condition as HTTP 529. Your script won't find the event among the things it loops over, because the SDK ends the stream and gives the reading code an error in its place. Put your error handling around the code that reads the stream.